Skills for the claude-quickstarts `openshell/` sandbox demo should be baked into the image, and sessions that need a memory store should use the `docker-memory/` demo instead, according to the repository's runbook. Requests to `/v1/skills/...` and `/v1/memory_stores/...` show as `DENIED` in `openshell logs`, and the worker may log `failed to download skill` before continuing without it. None of this is a fault. The blocks come from an allowlist of six routes, those that a session without skills or memory uses, written in the demo's `policy.yaml`.